**I accepted Claude Code's trust dialog in my home folder, so `claude rc` should work there now, right? It still says the workspace isn't trusted.**

Accepting it there doesn't count. For security, Claude Code's workspace trust dialog never saves trust for the home directory, so running `claude` there first can't satisfy the check made by `claude rc` (the alias for `claude remote-control`, which starts Remote Control server mode). From v2.1.214, the error says so:

```text
Error: Workspace not trusted. /Users/you is your home directory, and for security home-directory trust is never saved, so running `claude` here first won't help. Run `claude rc` from a project directory instead (run `claude` there once to accept the trust dialog).
```

Change into a project directory, run `claude` there once and accept the trust dialog, then start Remote Control from that directory.